A software-training tool takes a screenshot, asks Claude where a toolbar button is, then draws a ring on the saved image and another on the learner's live screen. On high-density laptop displays the live ring overshoots the button while the saved one is right.

One pair of relative coordinates serves both targets. Divide the pixel position returned through the Claude API by the dimensions of the resized image Claude processed, giving values in [0, 1]. Multiply those by the dimensions of whichever surface you act on: the original image, a full-resolution scan, or a screen. HiDPI displays need another step, because screenshot pixels differ from the logical coordinates used on screen. Divide by the display scale factor as well, as in this Python:

```python
rel_x, rel_y = x / resized_w, y / resized_h
image_point = (rel_x * shot_w, rel_y * shot_h)
screen_point = (rel_x * shot_w / scale_factor, rel_y * shot_h / scale_factor)
```